When a PDF's structure is corrupted or needs debugging, the REFERENCE.md of the pdf skill in anthropics/skills turns to qpdf. A detailed view of the structure can be saved to a text file with `--show-all-pages`. For trying a repair, it names two commands: one runs `--check` on `input.pdf`, and the other runs `--fix-qdf` with `damaged.pdf` as input and `repaired.pdf` as output.

```bash
# Show detailed PDF structure for debugging
qpdf --show-all-pages input.pdf > structure.txt
# Attempt to repair corrupted PDF structure
qpdf --check input.pdf
qpdf --fix-qdf damaged.pdf repaired.pdf
```